**"invalid new-expression of abstract class type" in a Zoom Meeting SDK build**

When compiling against the Zoom Meeting SDK for Linux, this error points to an event listener class that leaves a pure virtual method unimplemented, according to the Zoom plugin's guide. The fix is to add every missing method, and an empty body is enough. Since methods and types may differ between SDK versions, the full list should be taken from the SDK headers. Interfaces with many such methods include `IMeetingServiceEvent` and `IMeetingParticipantsCtrlEvent`.